The event flow of a Claude Messages API stream has four stages:

1. `message_start` contains a `Message` object whose `content` is empty.
2. A series of content blocks follows.
3. One or more `message_delta` events indicate top-level changes to the final `Message` object.
4. A final `message_stop` event closes the sequence.

Each stream uses this order.